**JSON outputs: the all-at-once cases**

JSON outputs (`output_config.format` on the Claude API) usually stream a long string word by word after its first 200 bytes, but three kinds of value can arrive all at once:

1. A list of strings or numbers.
2. A string whose schema uses `enum`, `const`, `format`, or `pattern`.
3. Any long string when the request runs on Amazon Bedrock or on Claude Models on Google Cloud (Google managed).

The first two depend on the schema, and the third depends on the platform.